**Questions about missing and moved sources in owner-liveness-sweep**

*What does the action examine?* `owner-liveness-sweep`, in the anthropics/claude-plugins-community repository, sweeps the whole corpus of the plugin marketplace's external github.com entries for source availability and owner verification.

*How does a moved repository differ from a missing one?* A `repo_moved` finding means the repository's canonical `nameWithOwner` no longer matches the listed owner, as happens with a rename or transfer redirect; the listed URL should be reviewed or refreshed. A `repo_missing` finding means the repository does not resolve at all, having been deleted or made private. Both are reported.

*What if the owner login itself is gone?* That is `owner_missing`, reported when a login was deleted or renamed away. It carries one of two dispositions. With `verify-successor`, the owner's repos can still be reached at a canonical successor location, which typically follows a publisher rebrand or transfer, and the task is to verify the successor and refresh/re-pin the listing. With `review`, no repo resolves either, so the entries themselves are reviewed.

*Will the sweep delete an entry whose repository has disappeared?* No. It is report-only and never removes an entry or edits the marketplace. Results go to the step summary and a findings JSON.

*Does a non-resolving owner enter the baseline at adoption?* No. The `seed` mode, which writes a fresh baseline from live results, reports such owners and never baselines them.